**Q: Where exactly does `maxResultSizeChars` go? Need an example for a Claude Code MCP server.**

It goes inside the `_meta` object of the tool's entry in the MCP `tools/list` response, and the key includes the `anthropic/` prefix. This entry lets a schema tool return up to 200,000 characters before Claude Code moves the result to a file:

```json
{
  "name": "get_schema",
  "description": "Returns the full database schema",
  "_meta": {
    "anthropic/maxResultSizeChars": 200000
  }
}
```

The value counts characters, and it affects only `get_schema`. Tools on the same server that don't declare the key stay at the default of 50,000 characters. Claude Code won't raise a tool's threshold beyond 500,000 characters, whatever number you put there.